An online education company wants an adoption chart showing when staff start new Claude chats. The developer's script downloads all events from Claude's Compliance API and discards nearly all of them in a loop.

The Activity Feed, served at `GET /v1/compliance/activities`, has a filter named `activity_types[]`. Activity-type strings are the values it takes, and `claude_chat_created` is one of them. Passing `claude_chat_created` to `activity_types[]` asks the feed for that type of activity, which replaces the script's own filtering loop.

The call needs a key in the `x-api-key` header that carries the scope (permission) `read:compliance_activities` or `read:org_audit`. A Compliance Access Key created with that scope works, and so does a Console Admin API key created while the Compliance API was enabled.